**I always figured the region setting for Claude on Google Cloud only affects routing. Does it change what I pay?**

It can. On Claude Models on Google Cloud (Google managed), the region value selects an endpoint type, and for Claude 4.5 and later models two of the three types are priced 10 percent above the global endpoint. Those two are multi-region (`"us"` or `"eu"`) and regional (a single region such as `"us-east5"`).

As an example, Claude Sonnet 4.6 called through `"us-east5"` or `"eu"` costs 10 percent more than through `"global"`. In the regional case, the premium covers the infrastructure cost of dedicated capacity in that region. Google Cloud invoices you for this usage, and its Generative AI pricing page lists the prices.